**`tool_use_id` on Cowork's `tool_decision` event**

`tool_use_id` is the unique identifier of a tool call. Cowork's OpenTelemetry export, available on Team and Enterprise plans, places it on `tool_decision`, the event logged when a tool permission decision is made. A `tool_result` event for the same call, logged when the tool completes execution, has the same value. The shared identifier lets a permission decision be matched with the result of the call it covered.